**We configured custom data retention for our organization. I assume the chat history that Claude for M365 keeps on laptops follows that window automatically?**

It does not. Claude for M365 does not inherit custom data retention settings configured for your organization, and it has no administrator-configurable retention window of its own. The data it stores on each device also has no expiry by age, apart from the sensitivity label list in local storage, which is removed the next time the add-in reads it once it is 7 days old.

If your policy requires a retention limit on this local data, the practical control is the device profile lifecycle, such as roaming-profile cleanup or reimaging, rather than a setting in the add-in.